`onChatNewMessageNotify` is the delegate callback through which incoming chat reaches the application in the Zoom plugin's Windows Video SDK example. It receives an `IZoomVideoSDKChatMessage*` and prints the sender's name and the message text.

```cpp
void onChatNewMessageNotify(IZoomVideoSDKChatHelper* helper,
                            IZoomVideoSDKChatMessage* msg) override {
    std::wcout << L"[CHAT] " << msg->getSendUser()->getUserName()
               << L": " << msg->getContent() << std::endl;
}
```

Errors travel through a different callback, `onError(ZoomVideoSDKErrors errorCode, int detailErrorCode)`, which the example uses to print both codes.